`mcpdod` is the local background daemon that holds the connections of `mcpdo`, the experimental connect-once client for Model Context Protocol (MCP) servers in the `@modelcontextprotocol/inspector` package. Its lifecycle is automatic. `mcpdo` starts the daemon on demand and stops it once the last connection has closed. Users never launch `mcpdod` by hand.